**Twenty-minute requests, then `502` or `504`**

Your proxy shows one or two Claude Code requests lasting about 20 minutes, and `502` or `504` errors come after them. If the model's sole upstream on the Claude apps gateway is the Anthropic API, configured as `provider: anthropic`, this pattern matches the long-thinking problem. The gateway option `timeouts.upstream_ttfb_ms` should stay unchanged. The setting to increase is `CLAUDE_STREAM_IDLE_TIMEOUT_MS`, delivered to developers by a policy in `gateway.yaml`.